**We haven't picked a data capture vendor or settled our data entry deadlines. Will the clinical-trial-protocol skill force a choice?**

It leaves room for both decisions. For electronic data capture (EDC), the skill in anthropics/life-sciences tells Claude to name the electronic case report form (eCRF) system, giving "Medidata Rave" and "REDCap" as examples, or to state "TBD". Sites reach the system through a secure web browser with role-based access control. The case report form (CRF) timelines are placeholders, written as "within [X] days". The example values offered are data entry within 3-5 business days of a visit and responses to data queries within 5 business days, and they are illustrations rather than fixed deadlines.